Before a meeting, a call or a catch-up, a user may want a briefing on the one person involved: who they are, recent interactions, important dates, relationships, groups and tags. In Bondery, the personal relationship manager plugin listed in the Claude marketplace, the read-only skill that reads these details and delivers that briefing is called catch-up.